A news-briefing service builds its digest through a long conversation with Claude, managed by an SDK helper object. One response comes back with `stop_reason: "pause_turn"`, and the developer starts writing raw request code and 404 handling to get it moving again.

The helper already covers this. It is the SDK thread helper for message threads, the beta Claude API feature that keeps a conversation on the server so turns send only new messages. Calling its send method with no messages resumes the paused turn. In Python, where `thread` came from `client.beta.messages.thread(...)`:

```python
resumed = thread.send()
```

The method is `Send()` in Go and C#, and `send_message()` in Ruby. The helper issues a continue request with an empty `messages` list. On a 404 error it replays the conversation in a new create request. Passing a new `user` message instead would be rejected while the turn is paused.